Copying terminal output into the team chat is how a developer at a bike-rental startup currently shares trace records from the company's Claude-powered booking helper. His colleagues want those records in the observability platform where they already watch the rest of the system.

The fix is on the export side. The Anthropic SDK emits OpenTelemetry spans, its trace records, inside the application, and the application's exporter sends them onward. His current console exporter only prints them. He replaces it with an OTLP exporter that points to the team's observability platform, and the spans are sent there instead.

His Claude calls need no edits, since the SDK uses whichever tracer provider (the object that creates spans and passes them to the exporter) the application registers. The OpenTelemetry docs cover exporter setup for Python, TypeScript, .NET, Go, Java, PHP, Ruby and Rust.